The prototype that Ravi built for a publishing house gets halfway and stalls. Claude replies that it wants a document edited and supplies a tool name and inputs, but nothing in his Python code passes that request along to the separate process where the editing happens.

The missing piece is a `call_tool()` method on his custom Model Context Protocol (MCP) client class, which wraps the Client Session from the MCP Python SDK. The method executes one specific tool on the MCP server:

```python
async def call_tool(
    self, tool_name: str, tool_input: dict
) -> types.CallToolResult | None:
    return await self.session().call_tool(tool_name, tool_input)
```

Ravi passes the tool's name as a string and the input parameters provided by Claude as a dict. The method hands both to the session, which is the connection to the server, and returns the result, typed `types.CallToolResult | None`. His application then sends that result back to Claude.